Claude Fable 5.2 differs from earlier models in several ways that matter when prompting it. Watch for these behaviors:

- A turn ends before the work is done.
- A coding agent copies existing code, or reports problems and leaves them.
- Long agentic turns look silent.
- Agent sessions start more subagents than the task needs.
- Agents ask for approvals they don't need, or hold routine work.

Safeguard refusals have their own signal: the request returns `stop_reason: "refusal"`.